**Q: My call to Claude came back without an error. Does that mean the answer is finished?**

A successful request doesn't guarantee a finished answer. Errors indicate that the API failed to process your request. A successful Claude Messages API response is different: it always includes a `stop_reason` field, which tells you why Claude stopped generating. The value might be `end_turn` (Claude finished naturally), `max_tokens` (your token limit was reached), `tool_use` (Claude is calling a tool), `refusal` (Claude declined), or one of several others.

Read `stop_reason` on every response and let it choose your next step: use the response as-is, continue the conversation, retry the request, or fall back to another model. Error handling alone won't catch these cases, because the request itself succeeded.